**Q: We're moving an app off Amazon Bedrock and onto the Claude API directly. It runs happily on Claude Sonnet 4.5 today, so can we keep that model after the move?**

No. The app works now because Amazon Bedrock sets its own retirement schedule and its `bedrock-runtime` still serves Claude Sonnet 4.5. On the Claude API, Claude Sonnet 4.5 (`claude-sonnet-4-5-20250929`) was retired on Nov 30, 2026 and is no longer available. The same retirement date applied to Claude Platform on AWS, Claude Models on Google Cloud (Anthropic managed) and Microsoft Foundry, so none of those will give you the model either. Plan a model change along with the platform change. The current Sonnet is Claude Sonnet 5.6, with the ID `claude-sonnet-5-6`.